An auction house uses Claude Opus 5.5 on the Claude API to catalogue consigned antiques. Staff upload several high-resolution photos per lot, and to save bandwidth the developer's code recompresses any photo once it is a few turns old. Long cataloguing sessions have started returning 400 errors.

The recompression is the cause. Claude Opus 5.5 has preserved thinking, which ties each thinking block to what came before it in the conversation. When application code clears, shortens, or re-encodes something it already sent, the thinking after that content becomes invalid, and the request fails the prefix check.

The fix is to move the work earlier. Downscale each photo before it goes into a request for the first time, then send that same version on every later request. Long tool results, such as provenance lookups, follow the same rule: trim them before the first send and leave them untouched afterward.